The support lead at a software firm already organizes customer contact around campaigns and wonders whether the company's Android app can take part too. The `contact-center/android` skill in the partner-built Zoom plugin says that the Zoom Contact Center SDK for Android does support campaigns, and that it does so through two things: a web campaign service and campaign metadata. The skill lists this support separately from the four channel services for chat, video, ZVA and scheduled callback, and it names campaign mode among the uses it is meant for. One detail matters when the developer builds it: campaign mode is identified with `apiKey` in the `ZoomCCItem`, the object that defines a channel and its identifiers.